**Review checklist: what Claude Tag can reach and what it has accumulated**

Claude Tag works in Slack channels under its own service accounts, and its work leaves material behind. This checklist suits an Owner of the Claude organization reviewing a deployment, particularly one configured to keep protected health information (PHI) away from Claude Tag.

- **Connections.** Open each approved channel's `Claude’s access` table, which shows the resolved set of access. Claude Tag has no credential of its own for an external system until someone adds a connection: an Owner, or on Enterprise also a Claude Tag admin or a channel manager. At a healthcare organization, the EHR and clinical tools should remain unconnected.
- **Memory.** Each workspace and each channel has memory files. An Owner can open them, edit them, or delete them. Deleting a memory file does not delete session transcripts.
- **Scheduled work.** The Activity page lists it.
- **Actions in connected tools.** Look in each tool's own logs, under Claude Tag's service accounts. Work that a member's personal claude.ai connector carried out appears under that member's name instead, so searching the logs for the service accounts alone will not show it.
- **Published artifacts.** An artifact is a page hosted on claude.ai. Anthropic holds whatever reaches one until either the channel's scope is removed or the organization's retention rules for shared artifacts delete it.

To remove a channel's scope, use `Remove this scope` in the ⋯ menu on the channel's page, if the menu lists it. That deletes the channel's transcripts, memory, routines, and published artifacts. It does not reach notes saved to shared workspace memory, transcripts in other channels, or the pages, tickets, and pull requests Claude Tag created in connected tools.